A regional sales director, Tomás, notices that his people spend their afternoons switching between a customer database, a calendar and a mailbox, typing updates into each. He asks what a team might gain from pulling that work into one place.

Jared Sires, who built the Claude Cowork Sales plugin for Anthropic's sales team, gave his view of the gain in Anthropic's June 5, 2026 article: "Our sales people can get back to having meaningful conversations instead of going to update all these different applications."

His claim rests on how the plugin is set up. It packages skills and MCP connectors, and a new hire who installs it on day one gets 20-plus skills already wired into Salesforce, Intercom, Gong, Google Calendar, Gmail, Google Drive and BigQuery.